Claude Code hooks, according to the plugin-dev hook-development skill, are loaded when a session starts and cannot be hot-swapped. Editing `hooks/hooks.json`, the file where a plugin defines its hooks, won't affect the current session. Newly added hook scripts won't be recognized, and changed hook commands or prompts won't update. Claude Code must be restarted by exiting and running `claude` again.